**Briefing: two cautions attached to the Zoom plugin's iOS join example**

*Where the example lives.* The GitHub repository `anthropics/knowledge-work-plugins` contains `partner-built/zoom-plugin`, the Zoom plugin, which is a Claude plugin for planning, building and debugging Zoom integrations. Within it, the file `skills/video-sdk/ios/examples/session-join-pattern.md` belongs to the video-sdk skill and holds a Swift example called "iOS Session Join Pattern". The example ends with two notes for developers of Zoom Video SDK iOS apps.

*First note: when media starts.* The last part of the example's function joins the session and then turns on media, with audio ahead of video:

```swift
try videoSDK.joinSession(
  sessionName: sessionName,
  userName: userName,
  token: token
)

try videoSDK.audioHelper.startAudio()
try videoSDK.videoHelper.startVideo()
```

The code places `startAudio()` and `startVideo()` immediately after the `joinSession` call. The note refines that timing by advising that media start be triggered after the successful join callback. The advice is conditional, since it applies "when possible".

*Second note: token expiry.* The `token` argument above is obtained once, at the top of the function, and the sample code contains no logic for what happens when it expires. The note on this point reads: "Keep token expiry handling (refresh/rejoin) explicit." It names refresh and rejoin as the forms that this handling takes and leaves the implementation to the app.

*What to check in code built from the example.* A reviewer can ask whether audio and video start from the successful join callback where that is possible, and whether the app's refresh or rejoin handling for an expired token is written out explicitly.